Docker MCP is the container management entry in the list of Model Context Protocol (MCP) servers kept by the claude-automation-recommender skill, which ships in the claude-code-setup plugin of anthropics/claude-plugins-official. The skill recommends it in three cases: a Docker Compose file exists (container orchestration), a Dockerfile is present (building images), or containers need debugging (inspecting logs, exec). Its quick-reference detection table ties the server to a `docker-compose.yml` file.